An architecture student preparing a studio presentation has one reference picture on his laptop. He would like to look for images starting from that picture, and he also needs drawn artwork for some slides and photographs for others.

The Unsplash plugin for Claude, which finds free HD images from Unsplash, lists separate tools for different kinds of search. There are six search tools:

- `search_photos`
- `search_illustrations`
- `search_collections`
- `search_users`
- `search_related`
- `search_by_image`

The plugin also provides `upload_image_for_search`. Going by the tool names, `upload_image_for_search` and `search_by_image` match his wish to begin from the reference picture, while `search_illustrations` and `search_photos` match the split between artwork and photographs. He can add the plugin through the "Add to Claude" link at claude.com/marketplace/plugins/unsplash.